**Q: My teammate and I both run Claude Code on Windows with Git for Windows. She logs in with claude.ai and gets PowerShell as well as Bash. I'm on Amazon Bedrock and only get Bash. What's different?**

The default depends on how you connect. With Git for Windows installed, Claude Code's PowerShell tool is available alongside the Bash tool, and it is on by default for claude.ai and Console accounts. In Amazon Bedrock, Google Cloud's Agent Platform, and Microsoft Foundry sessions, you have to enable it by setting an environment variable:

```
CLAUDE_CODE_USE_POWERSHELL_TOOL=1
```

The same variable also works as an off switch. Setting `CLAUDE_CODE_USE_POWERSHELL_TOOL` to `0` turns the PowerShell tool off.